Two buttons in a résumé-building app call the Claude API through the same client. "Improve this bullet" recovers from declined requests by moving to another model. "Write my cover letter" hands the refusal straight to the user. Both were supposed to be covered.

The app uses the client-side fallback middleware, which retries a refused request on another model. That middleware handles only calls to the beta Messages methods. A call made any other way gets no fallback from it.

The developer should compare the two code paths and see which method each one calls. If the cover-letter feature doesn't use a beta Messages method, its request skipped the fallback. Moving that call to the beta Messages methods brings it within the middleware's reach. Server-side fallback or the app's own retry code are the other ways to retry on another model.